Writers using a screenplay app ask Claude to rework single lines of dialogue. The developer feeds the old line into a pattern search, so punctuation gets treated as wildcards, and a line like "What?" sometimes changes in scenes that nobody mentioned.

The app's Python backend handles Claude Platform's text editor tool, `str_replace_based_edit_tool` (type `text_editor_20250728` for Claude 4 and later models), for `claude-opus-5-6`. The tool's `str_replace` command carries `old_str` and `new_str`, and it requires an exact match for the text to be replaced. The backend should compare literally and make sure there is exactly one match:

```python
count = content.count(old_text)
```

Here `content` is the script's text and `old_text` is the value of `old_str`. The edit goes ahead only when `count` is 1. Otherwise the backend returns an appropriate error message in a `tool_result` with `"is_error": true`, saying that nothing matched or how many places did.